Twice, already finished, or never: these are the ways an event sent by a client can come back on a Claude Managed Agents stream. Coming back twice, first with `processed_at` null and later with a timestamp, is the behavior of `user.message` and `user.interrupt`. Coming back already timestamped happens to events that are processed on receipt, namely `user.define_outcome`, `user.custom_tool_result` and `user.tool_result`. Never coming back is the case of a `user.interrupt` sent while the session is paused at its budget, which the session accepts and ignores.